**Answering a calendar question by attaching an MCP server after the user turn (Python, beta)**

A user asks about a meeting, and the application makes a calendar MCP connector server available to Claude Opus 5.6 at that moment. The user's message comes first, then a `role: "system"` message adds the server's toolset, while an ordinary tool stays declared in `tools`. Everything goes through the Python SDK's beta Messages API method, `client.beta.messages.create`, with two headers in `betas`.

```python
client = anthropic.Anthropic()

get_weather = {
    "name": "get_weather",
    "description": "Get the current weather for a location.",
    "input_schema": {
        "type": "object",
        "properties": {"location": {"type": "string", "description": "City name"}},
        "required": ["location"],
    },
}
calendar_server = {
    "type": "url",
    "url": "https://mcp.example.com/calendar",
    "name": "calendar",
    "authorization_token": "YOUR_TOKEN",
}
add_calendar = {
    "role": "system",
    "content": [
        {
            "type": "tool_addition",
            "tool": {
                "type": "tool_definition",
                "definition": {"type": "mcp_toolset", "mcp_server_name": "calendar"},
            },
        },
    ],
}

response = client.beta.messages.create(
    model="claude-opus-5-6",
    max_tokens=1024,
    betas=["inline-tools-2026-09-15", "mcp-client-2026-09-15"],
    mcp_servers=[calendar_server],
    tools=[get_weather],
    messages=[
        {"role": "user", "content": "When is my first meeting tomorrow?"},
        add_calendar,
    ],
)
```